# Decision guide: four questions before prompting a video with QuickDesign

The QuickDesign skill (the quickdesign plugin in anthropics/claude-plugins-community) gives Claude rules for handling text that a user supplies for an AI video.

**Is the text meant to be spoken?**
When a user hands over a paragraph of speech-style text, the skill has Claude ask once: "Should the character SPEAK this (audio on, dialogue-matched), or use it as direction only?" On a regeneration request where the intent is obvious, the question is skipped.

**Should the wording be kept?**
- If it is a script (TTS-style, or text-to-speech, narration) and `--generate-audio` is on, it goes into the prompt verbatim as quoted speech, with camera, lighting and framing context kept around it.
- If the prompt is pure action with no spoken content, the text may be stripped, after checking first.

**Who is speaking?**
- If the reference image or the brief identifies the gender unambiguously, the prompt uses `She says: "..."` or `He says: "..."`.
- Otherwise it uses `The person says: "..."`. A filename or a first name is not evidence: a file called "alex_intro.png" might show a man or a woman. User-supplied references can also be neutral or non-human, and the skill treats a hardcoded `He says` on a female reference as a real bug.

**Does the clip need extra seconds?**
Padding of 1-2 seconds is added to a Seedance 2.0 segment in two cases only:
- A meaningful gesture or beat follows the speech, such as a turn to camera with a smile, which needs about 1s.
- The closing segment needs about 1s of visual breath to land the CTA (call to action).

The skill warns against padding to "be safe". It says Seedance fits the audio to the requested duration, so surplus time becomes dead air or stretched mouth movement.